# Questions about how Claude Code fetches marketplace plugin files

These answers concern plugin entries in a Claude Code marketplace's `.claude-plugin/marketplace.json`, where each entry's `source` says where to fetch one plugin.

**My plugin's repository isn't on GitHub. Can I still list it?**
Yes. The `url` source type takes a git repository by URL on any host. If the plugin is only a subdirectory of that repository, `git-subdir` accepts a git URL in its `url` field.

**Can a plugin come from somewhere other than git?**
Three source types cover that. An `archive` source is a zip file downloaded over HTTPS, an `npm` source is an npm package, and a `command` source is a directory produced by running a command on the machine where the plugin is installed.

**Can an entry stay on a particular revision?**
A git-based source supports pinning to a `ref` or a `sha`.

**My plugin sits at the marketplace root and runs a file from a git submodule. What must I do?**
Write the file's path literally in the plugin's hook or server configuration, for example `${CLAUDE_PLUGIN_ROOT}/vendor/tool/run.sh`. Claude Code v2.1.295 or later fetches only submodules that hold plugin files, and it reads those paths to learn whether a root plugin needs them. It cannot detect a path that a script constructs while running.

**Will that reference fetch only the one submodule?**
No. For a plugin at the root, the directory that contains `.claude-plugin/`, a reference into any submodule causes every submodule to be fetched. Relocate the plugin to a subdirectory if a large submodule serves only your build.